**A colleague told me I need Node.js to run the tests for Anthropic's Rust SDK. That sounds odd for a Rust project. Is it true?**

Your colleague is correct. The contributing guide of the Anthropic SDK for Rust (anthropics/anthropic-sdk-rust) lists Node.js among its prerequisites and ties it specifically to the tests, linking to https://nodejs.org. With Node.js in place, the tests are run through a script in the repository:

```sh
./scripts/test
```

You'll want this working before you submit anything, since the guide's pull request steps ask contributors to run the test suite and confirm that all tests pass.